# How to test a GitHub Enterprise Server connection for Claude Code

Claude Code can work with repositories on GitHub Enterprise Server (GHES), a GitHub instance that your organization manages itself. This support is available on Team and Enterprise plans. An Owner of the Claude organization connects the instance once, and the connection then serves cloud sessions and automated pull request reviews.

## Run the test

1. Go to **Organization settings > Git providers** at https://claude.ai/admin-settings/source-control#github-enterprise.
2. Find the GHES connection and open its **More options** menu.
3. Select **Test connection**.

Follow the same steps whenever you want to test again.

## Read the result

Testing the connection may produce a message about a second test. That second test reaches your instance the way Anthropic-hosted cloud sessions reach it. Two messages concern it, and they call for different responses.

| Message | What to do |
| :- | :- |
| `Connection test passed, but a second test failed.` | If a firewall protects your instance, allow all of Anthropic's outbound IP addresses. |
| `Connection test passed, but a second test could not run.` | Wait a few minutes and try again. |

The word "all" matters in the first row. The second test can come from different addresses than the first test did, so a firewall rule that covers only some of Anthropic's outbound IP addresses can let the first test through and still block the second.

The two messages differ only in their last words, so read them to the end. "Failed" sends you to the firewall configuration, while "could not run" asks for another attempt after a short wait. In both cases, finish by selecting **Test connection** again to see the new result.